A chat product with an "edit message" button lets users rewrite something they said several turns ago. If that product runs on Claude Sonnet 5.6 and includes the model's earlier thinking blocks (the response content that holds its thinking) in the next request, the modified history can lead to a 400 error. The reason is laid out on the Claude Platform page titled "Preserved thinking", found at https://platform.claude.com/docs/en/build-with-claude/preserved-thinking.